**Troubleshooting Message Batches in the Python SDK**

These entries cover the Message Batches API, which runs groups of Claude Messages API requests asynchronously. In the code, `client` is an `anthropic.Anthropic()` instance and `message_batch` is the batch object returned at creation.

**`request_counts.errored` is above zero after the batch ended.**
A retrieved batch carries `request_counts`, whose fields include `processing`, `succeeded` and `errored`. The count says how many requests failed, and the individual results say why. Note the doubled attribute: the API error sits at `result.result.error.error`.

```python
batch = client.messages.batches.retrieve(message_batch.id)
print(batch.request_counts.errored)

for result in client.messages.batches.results(message_batch.id):
    if result.result.type == "errored":
        print(result.custom_id, result.result.error.error.type)
```

When the printed type is `invalid_request_error`, the request failed validation. Fix its contents first, then retry. Any other type indicates a server error, and that request is safe to retry.

**Some results have the type `"expired"`.**
Resubmit those requests. Collect their `custom_id` values, look up the original inputs and send them again.

**The result handler fails with a syntax error on `match result.result.type:`.**
The interpreter is probably older than Python 3.10, the first version with `match/case`. Either upgrade or branch with `if/elif`, as the snippet above does with a plain `if`.

**The results of an old batch are no longer available.**
Compare today's date with the batch's creation date. Results remain available for 29 days after creation, so a batch created 35 days ago is past its window. Schedule the download well within that period.

**The code can't find `Request` or `MessageCreateParamsNonStreaming` when rebuilding requests.**
Each type has its own module path:

```python
from anthropic.types.message_create_params import MessageCreateParamsNonStreaming
from anthropic.types.messages.batch_create_params import Request
```